**Q:** Should my sync retry the same request or skip the whole channel when the Claude Tag API won't accept the environment? The error says `runner_pool_restricted`, and I don't know what that refers to.

**A:** Do neither. The error refers to a restricted runner pool, an environment that only some members may use and that an organization owner chooses in claude.ai.

When the Claude Tag API (beta, Claude Enterprise organizations only) refuses the environment this way during a sync from version control, resend the channel's other settings without it. The resend is needed because the API stores none of a request's settings when it rejects one. Then report the difference between your configuration and the Slack channel's environment to an organization owner.